**More legal text than one Claude request can hold**

Lawyers regularly need a single overview of a very long filing or of a stack of connected contracts, and together that material can surpass Claude's context window (the limit on how much text one request holds). The workaround is to avoid sending everything at once. Cut the text into pieces of manageable size, request a separate summary of each piece from the Claude API, and finish by asking Claude to combine the partial results into an overall summary. Because the last step summarizes summaries, the technique is called meta-summarization.